**Why a commit trailer says "Claude" or "Claude Code" instead of a model version**

*I thought the co-author line always carried the full model name. Mine reads `Co-Authored-By: Claude Code <noreply@anthropic.com>`. We route through a custom `ANTHROPIC_BASE_URL`.*

The full name, such as `Claude Sonnet 5`, isn't always used. Claude Code's default trailer, added when `attribution.commit` is unset, has two fallbacks.

When Claude Code recognizes the model as a Claude model but can't confirm the exact version, the name is `Claude` alone. When it can't match the model ID to any Claude model, the name is `Claude Code`. A third-party model served through a custom `ANTHROPIC_BASE_URL` is an example of that second case, so your trailer means the model ID matched no Claude model. For fixed wording, set `attribution.commit` to your own text.